Anthropic's sample ticket-classification prompt, shown on its customer support solutions page, splits the model's response into two parts. First comes the analysis, written inside `classification_analysis` tags:

```
<classification_analysis>
In this section, break down your thought process:
– Quote the most relevant parts of the ticket content.
– List each category and note how it relates to the ticket content.
– For each category, provide arguments for and against classifying the ticket into that category.
– Rank the top 3 most likely categories.
</classification_analysis>
```

The final answer follows in `classification` tags, which hold a `category` tag for the chosen category and a `reasoning` tag for a concise summary.